**Q: Writing an MCP client. Can I skip header parsing and always fetch `/.well-known/oauth-protected-resource`?**

That wouldn't conform to the Model Context Protocol (MCP) specification, version 2026-07-28. Clients MUST support both ways of discovering Protected Resource Metadata, the RFC 9728 document that names a server's authorization servers, and the header takes precedence. When the parsed `WWW-Authenticate` header carries a `resource_metadata` URL, use that URL. If it doesn't, your client MUST fall back to constructing and requesting the well-known URIs in a fixed order. For an endpoint at `https://example.com/public/mcp`, the order is:

1. `https://example.com/.well-known/oauth-protected-resource/public/mcp`
2. `https://example.com/.well-known/oauth-protected-resource`

A server is only required to implement one of the mechanisms, so a client supporting just one could miss the metadata.